**Tracing a missing value in a spawn script**

When a value is absent in a script that launches self-hosted Claude Managed Agents (beta) sandboxes, look at who supplies it. A missing base URL means nobody set `ANTHROPIC_BASE_URL` on the poller's host, the only way it reaches the script. The work item's secret arrives as JSON on stdin, and the script copies it into `ANTHROPIC_WORK_SECRET` with `jq -r '.secret // empty'`. The session ID, work ID, environment ID and environment key come from `ant beta:worker poll --on-work`, as `ANTHROPIC_SESSION_ID`, `ANTHROPIC_WORK_ID`, `ANTHROPIC_ENVIRONMENT_ID` and `ANTHROPIC_ENVIRONMENT_KEY`.